The tunnel client in a Claude Enterprise MCP tunnel makes the outbound connection, using TLS and authenticating with a connect token. This layer keeps your tunnel's requests away from clients that have no valid token. If the connect token alone is stolen, the thief can divert requests to a tunnel client of their own, and those requests can fail. Reading them isn't possible with that token only, because the TLS session encrypts them from Anthropic to your proxy.